Upgrading a PHP service from Claude Sonnet 4.6 to Sonnet 5, or from Opus 4.6 to Opus 4.7, turns a deprecated setting into a 400 error. The setting is the fixed thinking budget, deprecated on the two 4.6 models and removed on Sonnet 5+, Opus 4.7+ and Fable / Mythos 5/5.1/5.2. In Anthropic PHP SDK code, the line to look for contains `budgetTokens`.

```php
// Before: 400 on Opus 4.7+, Sonnet 5+, Fable / Mythos 5/5.1/5.2
thinking: ['type' => 'enabled', 'budgetTokens' => 2048],

// After
thinking: ['type' => 'adaptive'],
```